Single sign-on (SSO) and the Compliance API remain part of the foundation for organizations that have already approved Claude chat. Data stays encrypted both in transit and at rest, and by default it is not used to train models, according to Anthropic. These existing enterprise controls and data practices underlie the unified Claude experience, the Claude Enterprise offering that combines chat with Cowork.